**Quick check on the customer-support plugin's /kb-article categories: known issues sit under Troubleshooting, and pricing sits under Billing & Account?**

Both are correct. In the knowledge base category structure suggested by the /kb-article skill, which ships in the customer-support plugin of Anthropic's knowledge-work-plugins repository, Troubleshooting has three subcategories: Common errors, Performance issues and Known issues. Billing & Account also has three: Plans and pricing, Billing questions and Account management.

```
Troubleshooting
├── Common errors
├── Performance issues
└── Known issues

Billing & Account
├── Plans and pricing
├── Billing questions
└── Account management
```

These are two of the skill's five top-level categories. The other three are Getting Started, Features & How-tos and Integrations.